**What kinds of emails does the inbox-manager skill have reply patterns for?**

The reply-drafting reference in the inbox-manager skill of Anthropic's Small Business plugin gives patterns for six types: a routine question, scheduling, a promise coming due, an unhappy customer, something that can't be answered, and declining.

A routine question gets its answer and a close, with no preamble. When a promise is coming due, Claude acknowledges it by name instead of pretending the conversation is new, as in this example from the skill:

```
Hi Tom,
Said Wednesday and here it is. Numbers attached.
Thanks, Ray
```